A participant's name, a meeting number, a password and a user type are the details passed when joining a Zoom meeting in the partner-built Zoom plugin's React Native example for Claude. They go into one object as `userName`, `meetingNumber`, `password` and `userType`. Note that `'123456789'` is quoted, so the meeting number travels as a string, while `userType` holds `1`. The values `'participant-name'`, `'123456789'` and `'meeting-password'` are placeholders. The method receiving this object is `joinMeeting` from `@zoom/meetingsdk-react-native`:

```tsx
const zoom = useZoom();

await zoom.joinMeeting({
  userName: 'participant-name',
  meetingNumber: '123456789',
  password: 'meeting-password',
  userType: 1,
});
```